"I gave you access to the grant-writing workspace yesterday," a colleague tells Amara, a new fundraising officer at a charity that uses a Claude for Work plan. Amara is about to ask for a link because she doesn't know where to look.

She has two ways to find it herself. In Claude, projects that other people have shared with a user appear in the "Shared with Me" tab, so Amara can open that tab and pick the grant-writing project from there. Claude also sends an email notification when someone shares a project, so her inbox should contain a message about it. A project is a self-contained workspace with its own chats, knowledge base and instructions, and sharing one with other members of an organization is available on Claude for Work plans, which are Team and Enterprise.